Omar has a small helper function that sends questions about PDFs to the Claude API with `max_tokens=8192`. It suits short answers, so he plans to reuse it for a detailed slide-by-slide spoken-style walkthrough of an investor presentation.

That budget is too small for the job. In the Claude Cookbook recipe "Working with charts, graphs, and slide decks", a full narration of a 27-page deck with `claude-sonnet-5-5` runs well past 20K output tokens and may take a few minutes. The recipe therefore bypasses its own 8192-token helper, sets `max_tokens=32000`, and streams the response, because the Anthropic Python SDK requires streaming for requests this long. With `client` as his `Anthropic()` client and `messages` holding the PDF and narration prompt, Omar writes:

```python
MODEL_NAME = "claude-sonnet-5-5"
with client.messages.stream(model=MODEL_NAME, max_tokens=32000, messages=messages) as stream:
    narration_response = stream.get_final_message()
```